**My shared error helper only sets `tool_use_id` and a message. Does computer use need more?**

I reuse one failure helper for all my Claude API tools and just added `computer_toolset_20260801`.

**Answer:** Two more fields belong in the block. When a desktop action fails, your application returns a `tool_result` with `is_error: true` and a short description of the problem, and that result also carries `"toolset_name": "computer"`. Failed results get no exemption here: the field appears on the result of every member tool (`left_click`, `key`, `scroll` and the rest).

```json
{
  "type": "tool_result",
  "tool_use_id": "toolu_01Sb4g7TkY9wLu3pX6zM8eQc",
  "toolset_name": "computer",
  "content": "Error: The key press could not be sent.",
  "is_error": true
}
```

If the failed call was one of several in a turn (a batch action), don't run the later calls. Answer them with the halt text "Not executed: an earlier computer action in this turn failed."